**Q: My chat app on the Claude API sends easy turns to an older model. Those responses now list `model_binding_mismatch`. Did my code corrupt the history?**

No, that entry does not point to a history edit. Each `thinking` block carries a `signature` recording the model that produced it, and on replay the Claude API first checks whether the current model can read that producer's blocks. If it cannot, the block is dropped and reported as `model_binding_mismatch` on that model's turns. Your routing caused the lost reasoning. A prefix break, where content before a thinking block was changed, is a separate finding. Track the two apart: report model drops as reasoning lost by routing, with the conversations and turns affected, next to your prefix-break count, so the product owner can decide whether the routing is acceptable.